Only the latest reminder reaches Claude Fable 5.1, even when an agent loop has added the same sentence after five rounds of tool results. The first four copies each have a later user message behind them, and the Claude API clears such copies. This holds when the reminder is sent as a `role: "system"` entry with `clear_at: "next_user_message"`, a beta that needs the header `mid-conversation-system-clear-at-2026-08-21`. For that reason the batching nudge, which asks for independent tool calls in one response, is added anew as a turn-scoped system message whenever tool results go back.